A skill, in the Skills feature for Claude API agents, is a folder that contains a `SKILL.md` file. Two levels of loading apply to it. By default only the skill's description is in context. Claude reads the complete file when the current task calls for it. Skills are therefore the place for task-specific instructions that Claude should take in only when they are relevant.